**Questions and answers for developers using anthropics/financial-services**

*How do I install Claude for Financial Services in Claude Code?*
Add the marketplace, install the core skills and connectors first, and then add named agents and vertical skill bundles as needed.

```bash
claude plugin marketplace add anthropics/financial-services
claude plugin install financial-analysis@claude-for-financial-services
claude plugin install pitch-agent@claude-for-financial-services
claude plugin install gl-reconciler@claude-for-financial-services
claude plugin install investment-banking@claude-for-financial-services
```

The `market-researcher` agent and the `equity-research` bundle take the same suffix.

*Where do the plugins sit in the repository?*
They are under `plugins/`. Named agents are in `agent-plugins/`, one self-contained plugin each, while `vertical-plugins/` has the skill and command bundles by vertical plus MCP (Model Context Protocol) connectors. Partner-authored plugins from LSEG and S&P Global are in `partner-built/`.

*How do I deploy an agent as a Claude Managed Agent instead?*
Export `ANTHROPIC_API_KEY` and run, for example, `scripts/deploy-managed-agent.sh gl-reconciler`.

*What does that script do?*
It performs four jobs: resolving file references, uploading skills, creating leaf-worker subagents and POSTing the orchestrator to `/v1/agents`.

*Is subagent delegation a finished feature?*
The README labels subagent delegation (`callable_agents`) a Research Preview capability. Security and handoff guidance is in the per-agent READMEs.

*What else is in `scripts/`?*
Besides `deploy-managed-agent.sh`, the directory contains `check.py`, `validate.py`, `orchestrate.py` and `sync-agent-skills.py`.

*Is there anything for Microsoft 365?*
Yes. `claude-for-msft-365-install/` holds admin tooling to provision the Claude Microsoft 365 add-in.